If a PHP tool's `run` closure throws, the exception is caught for you and Claude automatically gets a tool result flagged `is_error: true`. You cannot currently view that result ahead of its being appended to the conversation, because the beta tool runner in the Claude API's PHP SDK does not surface it. Developers who need to examine the error content, or swap in different content, turn to the manual `pushMessages()` pattern.